**Is the issuer `name` field purely cosmetic?**

*Tidying up our self-hosted Claude Managed Agents config. The `name` under `auth.issuers` looks like a log label, so I assume I can edit it whenever I want.*

It is a log label, but it has a second job. An `auth.issuers` entry describes an OpenID Connect identity provider whose tokens the server accepts, and its `name` identifies that issuer in log lines. The server also stores the `name` as part of the creator of each resource.

Because of that, don't change it once people have created resources. Pick the value you want to keep, such as `okta`, when you first write the entry, before anyone signs in and starts creating things.